**`HttpClient.getForecast` in the Kotlin MCP weather server**

`HttpClient.getForecast(latitude, longitude)` is an extension function in the Model Context Protocol (MCP) Kotlin weather server tutorial. It sends two requests to the National Weather Service API at `https://api.weather.gov`. The first gets `/points/$latitude,$longitude` and reads a URL from `properties.forecast`, failing with "No forecast URL available" when that value is null. The second gets this URL and formats each of the forecast `periods` as a string.

```kotlin
suspend fun HttpClient.getForecast(latitude: Double, longitude: Double): List<String> {
    val points = this.get("/points/$latitude,$longitude").body<PointsResponse>()
    val forecastUrl = points.properties.forecast ?: error("No forecast URL available")
    val forecast = this.get(forecastUrl).body<ForecastResponse>()
    return forecast.properties.periods.map { period ->
        """
            ${period.name}:
            Temperature: ${period.temperature}°${period.temperatureUnit}
            Wind: ${period.windSpeed} ${period.windDirection}
            ${period.shortForecast}
        """.trimIndent()
    }
}
```